**Q: No end user ever types into our Claude Managed Agents agent; it only calls third-party tools. So memory poisoning isn't a concern for us, right?**

It still is. Third-party tool output counts as untrusted input, just like user-supplied prompts and fetched web content. If a tool response contains a prompt injection that succeeds, the agent could write malicious content into any memory store it can modify. The damage then outlasts that session, because later sessions read the store's content as trusted memory.

Check how your stores are attached. In this beta feature, `access` defaults to `read_write`, so a store is writable unless you said otherwise. Set `"access": "read_only"` explicitly on reference material, on shared lookups, and on every other store the agent doesn't need to modify.